`transcripts/` and the review folders (`review-cases/`, `review-responses/`, `review-summaries/`, `review-notices/`) of an Enterprise Frontier Safeguards (EFS) S3 bucket can be opened to a customer's own users through those users' IAM policies. Allow `s3:GetObject` on the folders, `s3:ListBucket` restricted to them by an `s3:prefix` condition, and `kms:Decrypt` on the key. Earlier versions also call for `s3:GetObjectVersion` and `s3:ListBucketVersions` under the same limits. Grant nothing on other folders, since the key encrypts retained data as well.